Tomasz is building a Windows kiosk program for a clinic lobby's video desk. He wants his next step to run only after the app's credentials have been accepted, never after a rejection.

The `AuthServiceEventListener` template in the Windows Meeting SDK reference of the partner-built Zoom plugin (Anthropic's knowledge-work-plugins repository) handles this with a plain function pointer. The constructor takes `void (*onComplete)()` and saves it as `onAuthComplete`. The method `onAuthenticationReturn(AuthResult ret)` then invokes it under two conditions: the result is `AUTHRET_SUCCESS`, and the pointer is not null.

```cpp
AuthServiceEventListener::AuthServiceEventListener(void (*onComplete)()) 
    : onAuthComplete(onComplete) {}

// inside onAuthenticationReturn(AuthResult ret)
case AUTHRET_SUCCESS:
    std::cout << "Authentication successful" << std::endl;
    if (onAuthComplete) onAuthComplete();
    break;
```

Failure results only write an error message, so Tomasz's follow-up function never runs for them. Passing a null pointer is tolerated because of the `if` check.